**Q: Reviewing the synthetic test set for our Claude API eval, I spotted six cases with cut-off prompts and deleted them. Good to go?**

Not yet. When cases come from a generation pipeline, a defect in the output is a symptom of something upstream. Whatever clipped those six prompts has likely produced siblings of the same bug that your review missed, and deleting or hand-patching individual items leaves them in the set.

Trace the truncation back to the generator, adjust it there, and regenerate the cases. The rule for generated eval data is to fix the generator, not the filter.